HIPAA readiness and customer-managed encryption keys (CMEK) each block incoming personal data in a Claude Enterprise organization. Once either one is turned on, the organization can't receive content from a member's personal Claude account. The restriction holds for both migration paths: it makes no difference whether the member starts the move or an admin does. A member who wants a copy of their personal data can export it first, keeping in mind that the export leaves out the original files they uploaded.